A green banner saying "Payments are set up!" is in the mockups for a yacht-charter inquiry responder. It would appear the moment a charter company returns from approving the app and the server trades the approval code for tokens.

That wording claims more than the server knows. With Linked billing, the beta Claude Platform OAuth feature for billing Claude API requests to a customer's Claude organization, a successful code exchange shows that the customer is linked. It doesn't show that Anthropic can bill them. An organization can link before Anthropic can bill it, for example before it has billing set up. A request billed to such a customer can be refused with `user_profile_not_billable`. The banner should therefore say that the charter company is linked, as in "Your Claude organization is linked," and leave out any statement that billing is active.